**What to copy out of a JWKS document**

A JWKS document wraps a list of public keys (JWK objects) inside an outer object. When handing those keys directly to Claude Platform's Workload Identity Federation, copy just the list and leave the outer object behind. Anthropic will not refresh what you supply, so every signing key rotation at the identity provider requires a manual update, without which no exchange passes signature verification. The registered `issuer_url` serves only to check `iss`. The list becomes the `keys` value of an `inline` issuer:

```json
{ "type": "inline", "keys": [...] }
```